**Removing a worktree directory after a refused delete**

Before Claude Code v2.1.268, trying again did nothing when git or a `WorktreeRemove` hook failed to remove a background session's worktree: the second delete was refused like the first. Version 2.1.268 let the second delete remove the directory under four conditions. The worktree had to be a linked one under the repository's `.claude/worktrees/`, its tracked files had to have no uncommitted changes, it could contain no nested repository, and no other session's record could name it. A user could delete again from agent view, the research-preview screen opened with `claude agents`, or from the shell:

```bash
claude rm <id> --force-remove-worktree <worktree-id>
```